# Troubleshooting quick setup of the Claude Code GitHub Action

These entries cover `/install-github-app`, the Claude Code command that sets up `claude-code-action` (the GitHub Action that runs Claude Code in repository workflows).

**The command prints a notice and exits before setup begins.**
Check the repository's git remote. Only github.com repositories are supported, and a remote on gitlab.com or bitbucket.org produces exactly this result. If the aim is to run Claude Code from GitLab pipelines, use Claude Code GitLab CI/CD.

**Setup says GitHub CLI permissions are missing.**
Run the command shown in the message, then start setup over. The normal starting sequence is to install the GitHub CLI, sign in with `gh auth login`, run `claude` in the repository you are connecting, and type `/install-github-app` at the prompt.

**Setup finished, but an `@claude` comment gets no response.**
The pull request may still be unmerged. After you select **Yes, make these changes**, Claude Code pushes a branch of workflow files that already use your secret and opens GitHub with a pull request for you to create. The workflows stay off until you create and merge it. After the merge, tag `@claude` in an issue comment to test.

**The review workflow is on, yet one pull request has no review.**
Claude posts each review on the pull request, but it skips some pull requests. Drafts are one kind that it skips.

**You pressed Esc and don't know what state the repository is in.**
Esc halts setup partway. Any change that Claude Code was already writing to the repository is completed, and no new one is started. Read the closing message, which lists what already happened, for example a pushed branch or a saved secret.